"Blockers" is one of the three themes into which the Slack plugin's `standup` command, in anthropics/knowledge-work-plugins, has Claude sort a user's recent Slack messages. The command defines the theme as "Any questions asked that went unanswered, issues raised, or explicit mentions of being stuck". Under that definition, a question the user posted that received no answer counts as a blocker.